A `POST` to `/v1/vaults/{id}/archive` archives the vault with that ID in Claude Managed Agents (beta). A vault is the set of credentials tied to one end user.

```
POST /v1/vaults/{id}/archive
```

The call does not end sessions that are already running; they continue. A session created after the call that references the archived vault fails. Because credentials are re-resolved periodically during a session, the archival of the vault's credentials still takes effect in running sessions without a restart.